**What error do I get when the API fails mid-stream in Rust?**

*So my Rust service is streaming a Claude response, some text has already come through, and then the API reports a problem. What does that look like on my side, and how can I tell what went wrong?*

In the Claude API Rust SDK, an API error that occurs in the middle of a stream surfaces as `anthropic::StreamError::Event`. It has a `kind()` method, which is what you call to see the kind of error you received.

This applies to streams started with `client.messages().create_stream(params)`. Plan to handle that error in your service, because the SDK doesn't retry a stream once it has started. After inspecting `kind()`, your code chooses the next step, such as reporting the failure or issuing a new request.